**Q: I'm new to the earnings-preview-single skill in the S&P Global plugin. When the report shows a margin or a growth rate, how can a reader tell where it came from?**

The appendix shows it. The earnings-preview-single skill, part of the partner-built S&P Global plugin in Anthropic's financial-services GitHub repository, requires each calculated value (margins, growth rates, P/E, returns, y/y changes) to appear there with its full formula. Every component must be an `<a href="#ref-N">` link to the appendix row holding that raw data point, so the reader can click from the result to each input. Formulas written with plain-text numbers are not allowed. The skill's own example:

```html
Gross Margin = <a href='#ref-5'>Gross Profit $37.2B</a> / <a href='#ref-1'>Revenue $152.3B</a> = 24.4%. Source: S&P Capital IQ (calculated)
```